**Q: We hit `cannot_invite_emails_with_unverified_domains` on a Claude API organization invite. I assume it means the invitee hasn't confirmed their email address yet?**

A: That isn't what it means. The error concerns the domain of the address, not whether the individual has confirmed anything. In the Claude API's organization Invites resource, `cannot_invite_emails_with_unverified_domains` (HTTP status 400) means that the email address's domain is not one of the verified domains of the organization's parent organization. The relevant set of verified domains therefore belongs to the parent organization. Its `details` object is `CannotInviteEmailsWithUnverifiedDomainsErrorDetails`. A separate code, `email_domain_not_allowed`, covers the organization's own allowed list of email domains.